A separate deployment on Microsoft Foundry was one route to quicker responses from Claude Fable 5.2 and Claude Mythos 5.2 as of November 9, 2026. The other routes were Messages API requests on the Claude API and on both Claude Models on Google Cloud offerings, Anthropic managed and Google managed. The gain was output at up to 2.5x the speed, and the cost was premium pricing. Anthropic called this option fast mode.